`speed` is the dimension that tracks fast mode on `/v1/organizations/usage_report/messages`, the usage endpoint of Claude Platform's legacy Usage and Cost API for Claude Console organizations. It is useful for monitoring standard versus fast mode usage. A request groups with `group_by[]=speed` and filters with the plural parameter `speeds[]`, for example `speeds[]=fast`. Two values are valid: `standard` and `fast`.